**Decision guide: does Graphing Calculator fit the request?**

Graphing Calculator is a Claude marketplace plugin for drawing formulas. The questions below match common needs against what its listing states.

**Is the starting point a formula?** The plugin works from a formula that the user types, and it returns the graph of that formula.

**Are the important points needed as well as the shape?** The plugin calculates zeros, which are the places where a formula equals 0. It also calculates high points, low points and crossings, and it marks all of these on the graph.

**Is there more than one formula to look at?** A separate drawing for each is unnecessary, because the listing says that "Several formulas can share one graph". Someone comparing two curves can therefore view them together.

**Does the formula involve two variables?** When it is written in x and y, the plugin can show it in three dimensions as a surface.

**What comes with the plugin?** The listing shows a pair of included components. One is named `graphing-calculator`. The other is "Pagespool for gnuplot", and its listed connection is to api.pagespool.com, so a person who wants to know which address the plugin is listed as connecting to has that name to go by.

A request for a single annotated curve, for several curves on a shared graph, or for a 3D surface in x and y is covered by the plugin's stated abilities. The listing is at claude.com/marketplace/plugins/graphing-calculator, where an "Add to Claude" link is provided.